**Are Claude Enterprise groups scoped to one organization?**

*We have several organizations under one parent in Claude Enterprise. I assumed each had its own separate groups. Also, what does `rbac` mean in these Admin API paths?*

The letters stand for role-based access control. Groups are what link members to custom roles, which is why `rbac` shows up in paths like `/v1/organizations/rbac_groups` and in scope names.

Groups don't belong to a single organization. They belong to the parent organization and every organization beneath it. How many you can reach depends on the key. A key for one organization may hold the group scopes, `read:rbac_groups` and `write:rbac_groups`, and it reaches the groups available to that organization. To reach every group, use a key that works across all organizations.